The `expiresAt` property tells when a Claude Files API file expires, and it holds `null` if the file has no expiry. This describes `$client->files` in the Anthropic PHP SDK (0.43.0 or later) used with no beta header. Because `null` is a possible value, the property is read with PHP's null-safe operator `?->` before calling `format()`. In the line below, `$temporary` is an object returned by `$client->files->upload()`.

```php
echo $temporary->expiresAt?->format(DATE_ATOM), "\n";
```